With `--access-token`, the `ant auth print-credentials` command of the Claude API's `ant` CLI always reads a profile, meaning a stored login: the one that was named, or else the active one. An `ANTHROPIC_API_KEY` set in the environment does not override what is printed. The command also refreshes the short-lived OAuth token when that is needed, before printing it.

```sh
# Prints the profile's token even if ANTHROPIC_API_KEY is set
ant auth print-credentials --access-token
```